A yearly roadmap for a product built on Claude has to account for which models are legacy and what Anthropic has committed to about retiring them. Claude Fable 5.1, released September 1, 2026, is one such legacy model, with retirement not sooner than September 1, 2027. A planner can gather this information for all Claude models from a single Claude Platform page that reports each model's lifecycle status and retirement commitment. That page is called "Model deprecations" and is found at https://platform.claude.com/docs/en/about-claude/model-deprecations.